**Q: My understanding is that software can only cover part of immunogenicity risk for a designed binder. Does the binder-gauntlet back-tests page agree?**

It does. The page, in Anthropic's `anthropics/life-sciences` repository, divides immunogenicity in two. One part is computable, namely T-cell epitope content and aggregation, although the back-tests do not compute it. The other parts are described as decisive and not computable: impurities, route, target biology and pre-existing antibodies. The reference panel reflects this limit, since the page notes that its failures and safety cases failed for reasons no sequence descriptor measures, including pre-existing antibodies to a single-chain Fv framework and an intravitreal route.